**Q: I was browsing Anthropic's claude-for-legal repository on GitHub and saw a folder called cocounsel-legal. What is it, and who is it for?**

That folder holds CoCounsel Legal, an external plugin in the `anthropics/claude-for-legal` repository, found at `external_plugins/cocounsel-legal`. Its job is to bring Westlaw Deep Research into Claude, so that a user can ask a legal research question in a Claude conversation and receive a fully cited report with links to Westlaw and Practical Law sources. The plugin is for CoCounsel Legal subscribers. It sits in a repository that collects reference agents, skills and data connectors for legal workflows, including commercial, privacy, employment, litigation, regulatory and IP practice.